**What does the content block look like for a text file or PDF I've already uploaded to Claude? I keep guessing `"type": "file"` at the top level.**

`"file"` belongs one level down. The block's own type is `"document"`, and its `source` has the type `"file"` plus the ID from the Files API upload. In Python (SDK 0.124.0 or later):

```python
import anthropic
from pathlib import Path

client = anthropic.Anthropic()
uploaded = client.files.upload(file=Path("report.pdf"))

block = {
    "type": "document",
    "source": {"type": "file", "file_id": uploaded.id},
    "title": "Q4 Report",
    "citations": {"enabled": True},
}
```

Place the block in the `content` list of a user message in a Messages API request. Both `title` and `citations` are optional, and `{"enabled": True}` turns citations on.